An engineer at a translation platform plans to try connecting the production AWS account to Anthropic and disconnect it if anything looks wrong. The account calls Claude on Amazon Bedrock, and Anthropic has already given it access of its own.

That rollback plan won't work. Linking an AWS account or Google Cloud project in Anthropic's Verification Portal is what lets Anthropic tie user profile IDs, the per-customer identifiers on requests, to the platform's profiles. The platform has no way to unlink it on its own afterward. Linking can also change the account's access, including ending something Anthropic granted earlier, such as a data retention exemption.

Because this account already has its own access, the engineer should ask the Anthropic account team before starting the link. The same caution holds for projects on Claude Models on Google Cloud (Google managed).